A saved timing from last week makes a tempting reference for a new Claude API experiment, but it was taken under whatever traffic load and time of day applied then, and latency varies with both. A fair test times the current setup next to the change in a single run, with identical tasks and one client for both. Should the difference prove no larger than the noise, the honest report is "can't tell". These are ground rules of `/claude-api latency-optimize` in the claude-api skill.